**When a forecast has no route to the trial registry**

A forecasting run may be allowed to search the web while lacking both a registry connector and a web fetch tool, which leaves it unable to query the registry directly. For exactly that combination, trial records and search lists come from web search results instead. The substitute material is labeled as such, and readers of the final report are told about it. This fallback is defined in clinical-trial-forecast/reference/sources.md, part of the Clinical Trial Forecast skill in Anthropic's anthropics/life-sciences repository.